**Amazon Bedrock models that accept application-triggered summaries**

Developers calling Claude through the Messages API on Amazon Bedrock, as distinct from bedrock-runtime, can choose among eleven models when their application needs to decide when a conversation is summarized. The Opus options are Claude Opus 5.5, 5, 4.8 and 4.7. Claude Sonnet 5.5 and 5 qualify, as does Claude Haiku 5.5. Claude Fable 5.1 and 5 and Claude Mythos 5.1 and 5 complete the list. On these models the capability is the `compact-2026-09-04` beta named on-demand compaction.